Admins of third-party (3P) Claude Desktop deployments who relied on an entry in `managedMcpServers` to block MCP servers defined in users' and repositories' Claude Code files had a deadline: that effect lasted only until January 6, 2027, at the earliest. Keeping the block took two steps in order. First, every device had to be updated to 19.56994.1. Second, the admin set `strictPluginOnlyCustomization` to `["mcp"]`, a key introduced in that release on 2026-12-22.